**Is there a way to touch a cached prompt on Claude Fable 5.1 without paying for a reply?**

There is. While the conversation is idle, send the previous request again with `max_tokens` set to 0 and streaming off, timed a little before the 5-minute prompt cache entry would expire. Leave the prompt content untouched so the prefix still matches, and change only these fields:

```json
"max_tokens": 0,
"stream": false
```

This keep-alive refreshes the entry's timer and is billed as a cheap cache read with no output tokens. The 5 minutes count from the start of the last request that wrote or read the entry, so schedule from there. The technique applies equally to Claude Fable 5.2, Claude Mythos 5.2 and Claude Mythos 5.1. It isn't available with structured outputs or Message Batches.